Declaring the advisor tool in `Tools` is only part of a working Go request to the Claude API. The feature is in beta, so the call goes through the SDK's beta namespace, `client.Beta.Messages.New` with `anthropic.BetaMessageNewParams`, and the request has to carry the matching beta flag. That flag is the constant `anthropic.AnthropicBetaAdvisorTool2026_03_01`, set in this field:

```go
Betas: []anthropic.AnthropicBeta{anthropic.AnthropicBetaAdvisorTool2026_03_01},
```